When a person who is signing in with Claude lands on an error page and your app receives no redirect, check the scopes and the parameters that you sent. A scope that isn't allowed for the app needs to be switched on from the **Permissions** tab or left out. An absent or invalid parameter calls for a code fix. In this Beta Service, that is how both mistakes surface on a standard authorization request.